# Raw JSON schemas in the Claude Rust SDK

Structured outputs constrain Claude's response to a JSON schema supplied in the request. A schema is called raw when it is sent as plain JSON and not derived from a type in the programming language. That form suits schemas loaded from a file, taken from an OpenAPI spec or assembled at runtime.

A Rust program takes `Client` from the root of the `anthropic` crate. The request types `JsonOutputFormat`, `MessageCreateParams`, `MessageParam`, `Model` and `OutputConfig` come from `anthropic::types::messages`. The `json!` macro and `Value` come from `serde_json`.

```rust
use anthropic::{
    Client,
    types::messages::{JsonOutputFormat, MessageCreateParams, MessageParam, Model, OutputConfig},
};
use serde_json::{Value, json};

#[tokio::main]
async fn main() -> anthropic::Result<()> {
    let client = Client::from_env()?;

    let format = JsonOutputFormat::new(json!({
        "type": "object",
        "properties": {
            "name": { "type": "string" },
            "email": { "type": "string" },
        },
        "required": ["name", "email"],
        "additionalProperties": false,
    }));

    let question = MessageParam::user(
        "Extract the name and email: John Smith (john@example.com) wants a demo.",
    );
    let params = MessageCreateParams::builder()
        .model(Model::ClaudeOpus5_6)
        .max_tokens(1024)
        .messages([question])
        .output_config(OutputConfig::new().format(format))
        .build();
    let response = client.messages().create(params).await?;

    let contact: Value = response.parse_output()?;
    println!("{contact:#}");
    Ok(())
}
```

Follow the schema through the program. `json!` produces it, `JsonOutputFormat::new()` wraps it, `OutputConfig::new().format(format)` holds the format, and the builder's `.output_config()` method attaches it to the request. `Client::from_env()?` constructs the client, and `client.messages().create(params).await?` sends the call to Claude Opus 5.6, written `Model::ClaudeOpus5_6`.

On the way back, `response.parse_output()?` parses the structured output. Annotating the variable as `Value` yields a generic `serde_json` value, which works when no struct describes the data.

Schemas sometimes carry constraints that the Claude API does not support, such as `minimum`. Running the schema through `anthropic::json_schema::transform()` before sending moves those constraints into field descriptions.